A marketing director has a long list of AI ideas from her team, and few have shipped. She asks a colleague in change management what share of proposals reach daily use elsewhere, and whether program managers build anything themselves.

Anthropic's case study of Jamf's Claude rollout speaks to both. In Jamf's Marketing department, 62.5% of submitted use cases were in production, one of the highest conversion rates in the company. Competitive intelligence, SEO optimization, personalized social content at scale and AI-powered live chat were all live. The second answer comes from Enterprise Transformation, a 15-person team of strategic program managers whose job is to drive organizational change. Skills creators, meaning employees who build reusable Claude Skills, made up 60% of that team's licensed users.